**Q: Fastest way to see how our org is using Claude Enterprise and who's spending the most?**

Open the Analytics page from the user menu, or go to claude.ai/analytics. It's the quickest overall read on an organization. You'll find:

- weekly active users and seat utilization
- top connectors
- total spend month to date, quarter to date and year to date (MTD/QTD/YTD)
- spend by model
- a leaderboard of the top 10 users by spend

The leaderboard answers your second question. If you then want to know what's happening on one surface, the page has separate views that break down activity for chat, Claude Code, Cowork and Claude Design.